A ski resort's booking agent goes quiet in summer, and the developer wants to shelve its accumulated notes until December. Archiving sounds like a pause button, but for a Claude Managed Agents memory store (public beta) it is permanent, because there is no unarchive.

A memory store is a collection of text files, called memories, that persists across sessions. Once it is archived, it can't be attached to new sessions, the store itself can't be updated, and its memories can't be created or updated. Sessions that already have it attached keep the attachment, but the store rejects new memory writes.

An archived store could not be attached to December's new sessions, so the developer leaves this one unarchived. The `archive` operation suits a store that is finished for good, such as notes for a discontinued package.